**Fallback after a billed block: both requests are charged**

Fallback from Claude Fable 5 to Claude Opus 4.8 retries a request that a safety classifier refused. When the block itself was a billed one, the fallback does not cancel that charge: the blocked Fable 5 request and the Opus 4.8 request are each billed. The offset is on prompt caching, since the Opus 4.8 fallback input tokens are priced as a cache read. Server-side fallback applies that pricing automatically, while client-side fallback needs a fallback credit token.